Two nearly identical loops, one for the coordinator and one for the workers, keep drifting apart in Sofia's grant-research codebase. The Python recipe "Multi-agent teams under latency pressure and budgets" in the Claude Cookbook uses one coroutine, `run_agent`, for any agent, lead or helper. It is an ordinary Messages API tool-use loop (a model turn, its tool calls, the tool results sent back) with two additions. First, the team clock, a line such as `[elapsed 252s]` shared by all agents, is stamped onto the newest user message before every API call. Second, when a helper finishes, its final text is posted to the lead's inbox. Arguments such as `name`, `system`, `task` and `tools` vary per agent. When an agent makes several tool calls in one turn, the loop runs them concurrently.